A single field on the source struct is enough to describe a document for the Claude API in Go. A PDF referenced by address needs only `URL`, while a base64 PDF or a plain-text document needs only `Data`:

```go
anthropic.NewDocumentBlock(anthropic.URLPDFSourceParam{URL: "https://..."})
anthropic.NewDocumentBlock(anthropic.Base64PDFSourceParam{Data: b64})
```

These literals stay short because, with `anthropic.NewDocumentBlock` in the Anthropic Go SDK, `MediaType` and `Type` are set automatically.